At a translation agency, Fatima's pipeline receives reference material in many shapes: PDF bytes from clients, plain glossaries, links to online PDFs, slides already split into text and pictures, and files known by an ID. She has been pasting everything into the prompt as loose text.

The Claude Messages API offers a document content block, `type: "document"`, whose `source` comes in five kinds:

- Base64 PDF: `type: "base64"`, `data`, `media_type: "application/pdf"`
- Plain text: `type: "text"`, `data`, `media_type: "text/plain"`
- Content: `type: "content"`, with `content` as a string or an array of text and image blocks
- PDF URL: `type: "url"`, `url`
- File: `type: "file"`, `file_id`

A glossary, for instance, goes in like this:

```json
{"type": "document", "source": {"type": "text", "media_type": "text/plain", "data": "Invoice = Rechnung"}}
```

Her split-up slides fit the `content` kind, which mixes text blocks with image blocks.